One badly timed disconnect can deadlock a Claude Managed Agents session. The session goes idle waiting for the client, the client comes back, and the resolution never happens, because the SSE event stream does not replay what was missed. The dangerous moment is when an `agent.custom_tool_use`, `agent.tool_use` or `agent.mcp_tool_use` event is unresolved. A custom tool's call is owed a `user.custom_tool_result`, while a call with `evaluated_permission` equal to `ask` is owed a `user.tool_confirmation`. The remedy is to fetch the session's event list as well whenever the stream is opened.